Production experience outranks repetition in one Claude Managed Agents template for weekly technical briefs. Its prompt classes a report of what broke after shipping to production as signal, and dismisses as noise a paper that only re-demonstrates a known result on a new benchmark. The finished digest is delivered to Notion as a page with a date, placed under the team's field-watch database. These rules belong to the Field monitor agent.